"Admin consent granted, you can close this tab." is the message a Global Admin lands on after accepting Entra SSO consent for the Claude Office add-in. Just before it comes a permissions screen showing what the add-in reads, namely the user profile and extension attributes. To reach that screen, the consent URL has to be opened in a browser with the tenant's Global Admin signed in. Printing the URL and passing on that direction are Claude's instructions under the `/claude-for-msft-365-install:consent` command.